A developer at a logistics company maintains an internal shipment-tracking tool. Colleagues keep copying its records into Claude, and she wants to know whether there is a standard way to let Claude reach the tool directly.

The standard is the Model Context Protocol (MCP), which powers Claude's connectors, the links that give Claude access to outside tools and data. MCP can be thought of as USB-C for AI: a universal standard that lets Claude connect to many different applications through a single, consistent interface. Because MCP is an open standard, developers can build connectors for any tool, and those connectors work with Claude. For her, that means building a connector for the shipment tracker on MCP, the same protocol behind Claude's other connectors.